**Could the proxy in `ANTHROPIC_BASE_URL` be why a newer model won't save? Self-hosted Claude Managed Agents, `inference.provider` is `anthropic`, error is `model is not supported`.**

Yes, that is a cause worth checking. Under the `anthropic` provider, the server finds a model newer than its release by reading the provider's model list. A gateway named in `ANTHROPIC_BASE_URL` might not serve that list. The server then hasn't found the model, and saving an agent that names it fails with `model is not supported`.

You can use the model without the list by adding a model entry to the server's settings and restarting your servers. Set `effort_default` in that entry, because the model can otherwise inherit an earlier model's default effort level.